Replacing a user profile is restricted for Enterprise Frontier Safeguards (EFS) customers on Claude Platform. As long as the platform still serves the customer, the user profile shouldn't change, and a replacement that is needed has to stay within the limit on changes. Deleting the old profile removes its eligibility mark. For that reason, a customer who keeps zero data retention (ZDR) is moved to a new, approved user profile before the deletion.